**Claude availability in Southern Africa**

Claude is available in ten Southern African countries: Angola, Botswana, Eswatini, Lesotho, Malawi, Mozambique, Namibia, South Africa, Zambia and Zimbabwe. All ten are supported locations, that is, places where people can access Anthropic's AI assistant, according to the list published in the Claude Help Center.